**Runbook: giving a workspace more capacity before a launch**

Use these steps to loosen one workspace's limits through the Claude Rate Limits API with the Python SDK. They require Admin API credentials, and they do not apply on Claude Platform on AWS, which does not offer setting workspace rate limits.

**Step 1: start early.** Changes take effect within about an hour, and the previous values keep limiting the workspace's traffic until then. Schedule the update accordingly.

**Step 2: find the group's ID.** Limits belong to rate limit groups, and the update identifies its group by `rate_limit_id`, a string such as `rlt_01NwFawrTvAijwqn8AjKVBPS`. The organization rate limits endpoint gives it as the entry's `id`, and the workspace list endpoint gives it as the entry's `rate_limit_id`. When the workspace has no override on the group yet, list the workspace with `include_inherited=true`, which returns the groups whose limits can be set.

**Step 3: choose an action for each limiter type.** An integer of zero or more stores an override, which is a workspace-specific value. `None`, sent as `null`, clears the override, and the organization's value is inherited again.

**Step 4: send both actions together.**

```python
import anthropic

client = anthropic.Anthropic()

entry = client.organization.workspaces.rate_limits.update(
    "rlt_01NwFawrTvAijwqn8AjKVBPS",
    workspace_id="wrkspc_01JwQvzr7rXLA5AGx3HKfFUJ",
    limits=[
        {"type": "requests_per_minute", "value": 2000},
        {"type": "input_tokens_per_minute", "value": None},
    ],
)

for limit in entry.limits:
    print(f"{limit.type}: {limit.value}")
```

**Step 5: record the result.** The call returns the group's entry. If the workspace held overrides only on those two types, the loop prints one line, `requests_per_minute: 2000`. Note the time in the launch log so that the team knows when to expect enforcement.